**No status line, and searching `main.log` for `sessionStatusLine` turns up nothing at all. Doesn't Claude Desktop log every problem?**

It doesn't. In Claude Desktop on third-party (3P), a missing line with no log entry has two explanations. One is that your status line program printed nothing, an outcome that Claude Desktop doesn't log. A budget script that exits quietly when its data file is unreadable behaves this way. The other is that the `sessionStatusLine` key, which turns the feature on, hasn't reached the app. Restart Claude Desktop, then check which configuration source applies on that device, since the key belongs in the same source as your other keys. Running the program by hand in a terminal shows whether it prints anything.